Leaving the **Compliance API** switch off doesn't stop Anthropic from storing a record of role changes, group changes, invitations, and Claude sign-ins and sign-outs for an organization that manages Claude Desktop with the Enterprise Admin Console. Each entry can identify the acting person by IP address, device ID, and user agent, and can list names and email addresses for those involved. This record is the Claude organization's audit logs.